The team behind a coding assistant is simplifying its Claude Messages API calls by replacing per-block `cache_control` markers with a single top-level field. A reviewer asks whether the simpler form is billed differently, or whether it would let very short prompts be reused.

The answer to both is no. Automatic prompt caching (the top-level field) runs on the same infrastructure as explicit breakpoints (markers on blocks), so four things carry over unchanged:

* Pricing, such as 1.25 times base input for 5-minute writes.
* Minimum token thresholds for caching.
* Context ordering requirements, with the prefix built from `tools`, `system`, then `messages`.
* The 20-block lookback window, the limit on positions checked for each breakpoint when searching backward for an earlier cache entry.

What differs is who places the breakpoint. The team can migrate on any platform apart from Amazon Bedrock (`bedrock-runtime`), where automatic caching is unavailable.